# Design note: the example `/nda-first-review` skill for Claude

A skill teaches Claude to do one task a team's way. The example skill `/nda-first-review` reviews an inbound NDA against the team playbook, meaning the team's standard positions and fallback clauses. It differs from `/triage-nda` in Claude's Legal plugin, which sorts an NDA by how much review it needs. A skill you save yourself follows your own playbook's steps.

**Input.** The skill reads the whole agreement, schedules included, and takes the receiving party's side.

**Analysis by position.** Each playbook position yields three things: the clause quoted with its section number, a statement of whether it meets the position, and a risk rating. A quote and a section number give the lawyer something to find and confirm in the draft.

**Deviations and gaps.** These are reported differently.

- A deviation is a clause that departs from the position. It gets the fallback wording and a single plain-English line for the deal team.
- A gap is a position that no clause addresses. It gets the words "no clause found" and the names of the sections read.

**Output.** The review is created as a doc. A recommendation comes first, the points that need a lawyer's decision are listed, and sources and assumptions close it.

**Limits.** The skill does not send, sign, or forward anything.

**Behavior when shared.** Shared skills are view-only. A colleague who turns this one on and types `/nda-first-review` runs the author's steps.